**Q: We pay freelancers and an agency every month, so I'm curious about real dollar amounts. What did Copy.ai's customers spend before and after?**

Kyle Coleman, Chief Marketing Officer at Copy.ai, gave a figure in Anthropic's case study: "Some of our customers have gone from spending $15,000 to $20,000 a month on content creation with writers, freelancers, and agencies to now spending less than 20% of that." Note that this is Copy.ai's own account and that it applies to some customers rather than all of them. Coleman expressed the later spending as a share of the earlier amount, not as a dollar figure. Copy.ai is a go-to-market AI platform whose content tools are powered in part by Claude.